**Some of my Claude API latency ideas never made it into the tested combinations, and one was only timed on a single request. Are they lost?**

No, they get a trial late in the measured latency-optimization search, the staged process for weighing many changes on an eval. After the results are chosen, you run passes that remove each kept change once. In those same passes, add once each change left out of the combinations (sets of changes switched on together) and each change that hasn't yet met the eval. Your single-request timing falls in the second group, since it has shown seconds only. An addition that helps goes into the result, and the check then repeats once on the new result.